Get chat messages is the Compliance API endpoint (Claude Enterprise only) for finding the IDs of files that Claude gave a user in a chat. Call it before the chat is deleted, and collect each `claude_file_` ID in `generated_files` and in `files` on assistant messages. After deletion it no longer returns these IDs, and no endpoint lists a deleted chat's remaining files by chat. Its response might also omit some files that remain.